Everything at a dairy distributor shares private address space: route-planning tools, file servers, and office printers. Claude needs only the route-planning server, and the developer wants the component that forwards requests to be unable to reach anything else.

In a Claude Enterprise MCP tunnel, that component is the proxy, and without further configuration it can reach the default private ranges. To narrow them in the Helm `values.yaml`, put an `upstream` key beside `routes` and give it an `allowed_ips` list:

```yaml
gateway:
  config:
    routes:
      search: http://10.0.12.7:9000
    upstream:
      allowed_ips:
        - <narrowest-ipv4-range-covering-the-server>
```

The list replaces the default private ranges instead of adding to them, so it has to cover every server that has a route. Choose the narrowest IPv4 ranges that do so, because the limit protects against server-side request forgery.